The STDIO transport and the Streamable HTTP transport of the Model Context Protocol (MCP) differ in how many clients a server tends to have. A local MCP server that uses STDIO typically serves a single MCP client. A remote MCP server that uses Streamable HTTP typically serves many MCP clients. An MCP client is the component of an AI application that maintains the connection to a server.